Setting up build automation for a game studio, Aisha needs to know how the team's automated reviewer reaches GitHub, so she can install the right tool where the review will run.

The Code Review Plugin in Anthropic's claude-plugins-official repository integrates with GitHub through `gh`, the GitHub CLI. Its README lists four uses for the tool: viewing pull request details and diffs, fetching repository data, reading git blame and history, and posting review comments.

Because both the reading and the posting go through `gh`, the plugin requires it to be installed and authenticated, which is done with `gh auth login`. Posting happens when the command is run with its flag:

```bash
/code-review --comment
```

Without `--comment`, the review is written to the terminal only.